For a travel-itinerary agent built on the Claude Agent SDK, a developer wrote a wrapper script that injects each agency's credential at startup. She would rather have the client find the credential on disk.

That is supported for Linked billing, part of Claude Platform OAuth (a Beta Service), where each linked customer has an OAuth access token that bills only them. The Anthropic SDK, Claude Code, and the Claude Agent SDK can all read that token from a credentials file belonging to a configuration profile. Two environment variables point the client there: `ANTHROPIC_CONFIG_DIR` names the configuration directory, and `ANTHROPIC_PROFILE` names the profile.

```bash
export ANTHROPIC_CONFIG_DIR=/sandbox/anthropic-config
export ANTHROPIC_PROFILE=customer
```

With the profile called `customer`, the directory holds `configs/customer.json` and `credentials/customer.json`. She also unsets the sandbox's other credentials, such as `ANTHROPIC_API_KEY`, since each can take precedence over the profile.